# Diagnosing a refused first sign-in in Claude for Government

When a new employee is turned away from Claude for Government while colleagues sign in normally, a tenant administrator can work through four checks on the Identity and access page.

**1. Is the email domain verified?** Sign-in refuses a new person whose email domain isn't one of the tenant's verified domains. A subdomain counts as a separate domain, so verifying `example.gov` doesn't cover `sub.example.gov`.

**2. Do any routing rules exist?** A routing rule says that a person matching a condition is placed in a given organization. With none added, no new person can sign in, and a banner reports that no routing rules are configured.

**3. Does a rule match this person?** Claude for Government has no default organization and no fallback, so a newcomer who matches nothing is refused.

**4. Is the expected sign-in rule being skipped?** Read the status line on the rule. A **target deactivated** badge shows that the rule points at an organization that has been deactivated. A **stale value** badge shows that the condition refers to something that no longer exists, for example a domain removed from the verified list. A rule with either badge is skipped during evaluation. The **Last matched** or **Never matched** text tells when the rule most recently matched someone.

## Why colleagues still get in

Successful sign-ins by existing staff do not prove that the rules cover the newcomer. A person who already has an account and no longer matches any rule, for instance because the only rule covering them was removed, stays in their current organization and can still sign in. The refusal for matching no rule applies only to people who have no account yet.